Instructive error messages are the recommended content for a Claude API `tool_result` block that has `is_error` set to `true`. Such a message names what went wrong and says what Claude should try next. `"Rate limit exceeded. Retry after 60 seconds."` does both, whereas a generic `"failed"` does neither. The detailed version supplies the context Claude needs to recover or adapt without guessing.